**So here's a weird one. My Go call to `client.Messages.New` came back without an error, but there was no output. I did leave out the token limit. Wouldn't the SDK have complained?**

No. The Anthropic Go SDK doesn't verify that you filled in required body or query fields. When `MaxTokens` is unset, the SDK sends it as `0`. The Claude API can accept that value and return no output, which matches what you saw. Give the field a value in every request:

```go
message, err := client.Messages.New(context.TODO(), anthropic.MessageNewParams{
	Model:     anthropic.ModelClaudeOpus5_6,
	MaxTokens: 1024,
	Messages: []anthropic.MessageParam{
		anthropic.NewUserMessage(anthropic.NewTextBlock("What is a quaternion?")),
	},
})
```

If your code assembles `MessageNewParams` dynamically, add your own check for a zero `MaxTokens` before sending.